**Do I have to watch Security posture by hand, or can alerts come to me?**

*New admin here. I'd rather be notified than keep checking for changes.*

Alerts can come to you through your security information and event management (SIEM) system. The Compliance API Activity Feed records activities for changes in your organization's Security posture, and you run alert rules over those activities in the SIEM. Anthropic provides sample detection rules as a starting point.

Those samples depend on two things. The Compliance API has to be enabled for your organization, and your SIEM has to be storing the Security posture activities already, because the rules query what you have stored. Set up that flow of events first, then add the rules.